A tool's description, along with its name, is the basis on which `claude-opus-5-6` and the other models supported by the MCP connector (beta) choose when many Model Context Protocol (MCP) tools are available in a Messages API request. Clear and specific descriptions raise selection accuracy. "Lists open support tickets assigned to a given agent" tells the model more about when the tool applies than "Gets items" does.